**The first answer takes too long**

Visitors to Jonas's museum kiosk wait noticeably for the first reply of a session, although the kiosk sits idle for minutes beforehand. He has considered sending a throwaway question at boot just to get things moving.

The Claude Agent SDK for TypeScript has a function for this. Version 0.2.89 added `startup()`, which pre-warms the Claude Code CLI subprocess before `query()` is called. Pre-warming means starting that subprocess ahead of the first request. The release reported that this made the first query about 20x faster when the startup cost can be paid upfront.

That condition fits the kiosk, because Jonas can call `startup()` during idle time, before a visitor types anything. Version 0.2.111 then made `startup()` and `WarmQuery` part of the public TypeScript API.